Reviewing and updating wealth management tasks from a Claude conversation draws on a group of five tools. A new task comes from `nevis_create_task`, a single task is retrieved with `nevis_get_task`, and `nevis_list_tasks` lists tasks. Changes go through `nevis_update_task`, and removal through `nevis_delete_task`. All five are the task tools of the Nevis MCP connector, which lets people with an active Nevis account work with Nevis from Claude.